An engineering manager at a game studio counts his team's code-scanning projects after a product change and finds the list is short. One of the missing projects is for an old title, and he had archived it months earlier.

His studio is a Claude Enterprise organization, and the change was the retirement of the earlier version of Claude Security. The Claude changelog entry dated November 23, 2026 says most projects in Claude Enterprise organizations had moved automatically to the latest version. "Most" is the important word: some projects weren't moved, including ones that had been archived. That accounts for the old title's project. For any project that hasn't moved, Anthropic's instruction is to contact the account team, so that is his next step.